**New to async tools here. Someone suggested a "message the user" tool so Claude can report while jobs run. What's the setup?**

The tool exists because, on some Claude models, text written before a tool call such as `wait` can come back as a `thinking` block that is empty by default. The setup on the Claude API has three parts:

1. Define a tool that sends the user a message.
2. Declare it in `tools` on the first request of the conversation, just as you do with the wait tool.
3. Use the system prompt to tell Claude when to call it: for reports made while an async call is running. Also tell Claude to reply in ordinary text when no call is running.

The prompting guide for Claude Fable 5 has a sample tool, and that sample isn't specific to that model.